**The Research Desk workshop**

"Workshop: staff a research desk with agents" lives in `research-desk/` of Anthropic's GitHub repository anthropics/cwc-workshops. It is billed as the financial edition of the Claude Managed Agents workshop for the AI.Engineer World's Fair. In the coding workshop, one agent got a standing job on a repository. This one builds a different shape of long-running system, called a desk: many agents working in parallel, pooling what they learn into shared memory, and coordinated by an agent the user talks to. All of it sits behind a web console whose server does the orchestrating.